**How to clear the pre-flight checks for Steps 2 and 3 of the code-migration skill**

Anthropic's Claude Code Migration Kit (GitHub: anthropics/code-migration-kit-with-claude-code) ships a `code-migration` skill that places checks in front of the stress test (Step 2) and the translation (Step 3).

**Once Step 1 is signed off**

1. Read the §0 posture in the migration's rulebook first. A redesign migration makes the bakeoff invalid. In that case Claude is told to replace it with adversarial design-doc review and to tell the human why.
2. Confirm that the human has installed `.claude/settings.json` from `templates/settings.json`. The skill's instruction to Claude is "never install it yourself".
3. Run `prompts/03-stress-test.md`, which verifies that the settings file was installed.

**Once the stress test is signed off**

1. Look for `migration/manifest.tsv`. Prompt 01 generates it as its closing action.
2. Check the "referee price", the skill's term for how costly the target language's typecheck is. When it is cheap, Step 4 (compile) dissolves into Step 3 (translate).
3. If the dissolve applies, ask the human to take the relevant denies out of settings.json. The skill treats this edit as the human's act at the gate, and Claude must never change the file.
4. Run `prompts/04-translation-kickoff.md`, with `scripts/queue_runner.mjs` serving as the queue.

In both lists the settings file stays in human hands: the human puts it in place before Step 2 and makes any dissolve edit before Step 3, while Claude confirms and asks.